**Q: Half the turns of my conversations are gone in the Transcripts tab of the claude-api skill's full eval viewer. Browser bug?**

The cause is in your eval runner. Its trace writer, the code that saves each conversation to a trace file, is emitting the wrong format. Missing turns are one of three symptoms. The others are a whole conversation collapsed into one giant blob, and raw JSON like `{"type": "tool_use", ...}` printed literally inside a text bubble.

Correct the trace writer and rebuild the report. While you iterate, you can lint the traces without rendering anything:

```bash
node build-report.mjs <flow> --check
```

Here `<flow>` stands for the eval's flow directory, and `build-report.mjs` lives under `shared/evals/report` in the skill's base directory.